There are three ways for an IAM principal to get permission to open the Claude Console from Claude Platform on AWS. One is `AnthropicFullAccess`, through its grant of `aws-external-anthropic:*`. Another is `AnthropicLimitedAccess`, where the permission is conditional. The third is a custom policy. All three supply the same required action, `AssumeConsole`, which a custom policy writes as `aws-external-anthropic:AssumeConsole`.